**Q: I'm new to the Claude API. Is there a way to get Claude to reason through a hard problem first, and let me see how it got to the answer?**

Yes, the feature is called extended thinking. It gives Claude enhanced reasoning for complex tasks and offers transparency into its step-by-step thought process. When extended thinking is on, the response contains `thinking` content blocks, where Claude outputs its internal reasoning, and Claude draws on insights from that reasoning before it writes the final response.

Two details matter on Claude Sonnet 5.5 (`claude-sonnet-5-5`). Thinking text comes back empty unless the request sets `"display": "summarized"` inside the `thinking` parameter, and what you then receive is a summary of the reasoning. The model can also decide that a prompt needs no thinking, in which case the response has no thinking block.